**I keep a table of API error codes for our Ruby service. What did versions 2.21.0 through 2.24.0 add?**

Those Anthropic Ruby SDK releases, all from December 2026, added five API error codes:

- 2.21.0 (2026-12-14): `mcp_server_name_invalid`.
- 2.23.0 (2026-12-18): `organization_mcp_servers_disabled`, `organization_media_urls_disabled` and `schema_compilation_rate_limit_exceeded`.
- 2.24.0 (2026-12-21): `cmek_not_approved`, which was added to message creation.

If your table was built on a version before 2.21.0, all five are new entries. If it was built on 2.23.0, only `cmek_not_approved` from this range is missing.